Exemption status determines the route for a Class I medical device in the Clinical Trial Protocol skill, which is part of Anthropic's anthropics/healthcare repository. Without an exemption, the device is researched through the 510(k) Research Track. With one, the workflow skips that track and moves on to the FDA Guidance Search in Step 3. The exemption check is the Class I branch of the skill's Pathway Decision, Step 2A.2.